A single model can undercut a delegated, multimodel setup on cost by changing one setting. On DeepWideSearch, an information-seeking benchmark of 220 questions across 15 domains, Anthropic measured an orchestrator that handed work to a Claude Sonnet 5 worker. Claude Fable 5 equaled its result for 29% less, and its time per problem fell from 7.9 minutes at the default to 4.5 minutes. The Claude Platform setting responsible was effort, the cost-for-intelligence level, set to `low`.